**Q: Self-hosting Claude Managed Agents: does that change anything for zero data retention?**

Yes, for one arrangement. Self-hosted Managed Agents are eligible under Legacy ZDR, Anthropic's legacy zero data retention arrangement, and that is the only exception. Every other feature in Claude Managed Agents is ineligible for Legacy ZDR and for HIPAA readiness. The exception names Legacy ZDR alone and doesn't extend to HIPAA readiness.

Be careful with Anthropic's platform features eligibility table. It lists features that relate to both the Messages API and Managed Agents, and some of them exist in only one of the two. Each rating there describes the feature's eligibility in the Messages API, so a "Yes" in that table doesn't carry over to Managed Agents.